Sketches on whiteboards pile up at an event-staging company, so a developer plans a tool where crew members photograph a floor plan, get back a redrawn diagram, and ask about the latest lighting rigs. She checks the idea against Claude Opus 5.5.

Half of the plan matches directly. Claude Opus 5.5 accepts text and images as input, so the whiteboard photo and the crew's questions can go in. Its output is text, so it can return a written equipment list or a description of the layout rather than a picture.

The gear questions depend on dates. The training data cutoff for Claude Opus 5.5 is June 2026, and so is its reliable knowledge cutoff, the date through which its knowledge is most extensive and reliable. For rigs launched after June 2026, she can include the product details in the prompt.